# Decision Guide: Choosing a Stack for an MCP Server

Anthropic's mcp-builder skill makes a recommendation for each of four early choices in building an MCP (Model Context Protocol) server, a program that gives LLMs tools for using an external service.

**Which language?** Choose TypeScript, the skill's recommended option. Its stated grounds are high-quality SDK support and good compatibility in many execution environments, MCPB among them. The skill adds that AI models generate TypeScript well, helped by its broad usage, static typing and good linting tools.

**Which TypeScript SDK version?** Look at the project's `package.json`.
- If the server is new, use v2, `@modelcontextprotocol/server`, which is the current stable release.
- If the file already depends on `@modelcontextprotocol/sdk`, the project is on v1. That is the only case in which the skill allows v1, which receives bug and security fixes only.

**Which transport?** The answer depends on where the server runs.
- For a remote server, use streamable HTTP with stateless JSON. The skill considers it simpler to scale and maintain than stateful sessions and streaming responses.
- For a local server, use stdio.

**Endpoint coverage or workflow tools?** Aim for a balance.
- Comprehensive endpoint coverage gives agents the flexibility to compose operations, and some clients benefit from code execution that combines basic tools.
- Specialized workflow tools can be more convenient for specific tasks, and some clients work better with higher-level workflows.
- When uncertain, the skill says to prioritize comprehensive API coverage.